Tracing an overridden Claude Managed Agents session (beta) back to the agent it started from needs only the create response. Although fields such as the model and system prompt appear there in resolved form, with per-session overrides applied, two fields keep pointing to the agent and version that the overrides were applied to. They are `id` and `version` on the response's `agent` object.